The CREparser Lease Abstraction plugin for Claude, which abstracts commercial real estate leases, includes two components. The first is Creparser Leases, which connects to mcp.creparser.com. The second is named lease-abstraction, and its description covers abstracting and reviewing lease PDFs using CREparser. Both appear under "What's included" on the plugin's Claude marketplace listing.